The Slack plugin's `draft-announcement` command names two tools for Claude to call after the user has approved the announcement text. The first looks up the ID of the target channel, and the second creates the draft in Slack. In the order that the command prescribes, they are:

```
slack_search_channels
slack_send_message_draft
```